A workspace is what divides Enterprise Frontier Safeguards (EFS) traffic from other traffic on Claude Platform. It doesn't play that role on Claude Models on Google Cloud (Google managed), where EFS is in beta (Preview in Google Cloud's terms). There, the platform's Google Cloud project does the separating. Much EFS onboarding guidance is written with Claude Platform in mind, so a Google Cloud platform that follows it should read workspace-based separation as project-based separation. The project is reserved for end customers with EFS.